The overnight build of a Windows Zoom integration has failed, and the build engineer who finds it didn't write the code. The log shows this:

```
error C2259: 'AuthServiceEventListener': cannot instantiate abstract class
note: due to following members:
'void IAuthServiceEvent::onNotificationServiceStatus(...)': is abstract
```

According to the Windows Meeting SDK guide in the partner-built Zoom plugin (anthropics/knowledge-work-plugins), error C2259, "cannot instantiate abstract class", on a listener like this one means that one or more pure virtual method implementations are missing. Pure virtual methods are the ones marked `= 0` in the SDK's interface headers, and the Zoom SDK requires all of them to be implemented.

The notes under the error list what is absent. Here the lines after "due to following members" name `IAuthServiceEvent::onNotificationServiceStatus`, so the engineer can tell the authors exactly which method `AuthServiceEventListener` lacks.